An invoice is a fact, while a deal value sitting in a CRM is a hope. For that reason a forecast amount from the CRM must not be presented to a business owner as revenue, and any report containing both should label each one. The principle comes from the "What not to do" list in growth-pulse, the skill in Anthropic's Small Business plugin that instructs Claude on building a one-page sales and marketing check.